**Moving forward and backward through a batch list**

Going to the next page of Message Batches in the Claude API requires the ID at the end of the current page, and going back requires the ID at its start. The List Message Batches response from `GET /v1/messages/batches` supplies both, so there is no need to pull them out of `data`. Moving forward means sending `last_id` as `after_id`. Moving backward means sending `first_id` as `before_id`, as below, where `$FIRST_ID` holds that value:

```bash
curl "https://api.anthropic.com/v1/messages/batches?before_id=$FIRST_ID" \
    -H 'anthropic-version: 2026-10-21' \
    -H "Authorization: Bearer $ANTHROPIC_API_KEY"
```